The Data retention page in the Claude Console holds the **Encryption keys** section, where a Claude Platform organization manages its customer-managed encryption keys (CMEK), such as AWS KMS keys. Its address is platform.claude.com/data-controls/retention#encryption-keys. The page has a dropdown menu at the top, and when **Encryption keys** is missing from view, choosing **Organization** in that menu is the fix.